Seven steps take a list of bonds to a finished risk and return report. The work opens by gathering the portfolio's holdings and pricing all of the bonds. Reference data is added third and cashflows are projected fourth. Scenario analysis is the fifth step, curve context the sixth, and the seventh synthesizes everything into the report. This sequence is the workflow of `/review-fi-portfolio`, a command in the partner-built LSEG Financial Analytics Plugin published in anthropics/financial-services on GitHub.